**A test before loosening an EKS rule**

Should all service accounts in the namespace map to one Anthropic service account? If the answer is no, the Workload Identity Federation rule for the Claude API keeps the exact Kubernetes subject, `system:serviceaccount:<namespace>:<name>`, with no asterisk anywhere after `system:serviceaccount:`. If the answer is yes, a trailing `*` may be used, which makes the comparison a prefix match. Either value is placed in `subject_prefix`, and the loosened version looks like this:

```json
"subject_prefix": "system:serviceaccount:inference:*"
```